**Architecture question: in a multi-step AI code reviewer, where does the "how sure are we?" cutoff belong? Right now Claude Opus 4.8 applies it while hunting for bugs.**

Try moving it later. With Claude Opus 4.8, taking confidence filtering out of the finding step often helps. The model might obey conservative review instructions faithfully enough to identify a bug and then not report it, and a finding dropped at that point never reaches your later steps.

If your harness has a separate stage for verification, deduplication, or ranking, say so in the finding-stage prompt. Tell the model explicitly that its job at that stage is coverage rather than filtering. Asking for a confidence level and an estimated severity on each finding gives the later stage something to rank by.